A warehouse inventory system has a generic HTTP connector and no way to install libraries. Its maintainer wants Claude to summarize stock discrepancies, so he has to fill in the request headers by hand and isn't sure where his credential belongs.

For a direct HTTP call to the Claude API, the Developer API key (the secret created in the Claude Console) goes in the `Authorization` header, following the word `Bearer`. The legacy `x-api-key` header can carry the key as an alternative. He should pick one of these two headers and not send both. Using `Authorization`, a request to the Messages endpoint begins like this:

```http
POST /v1/messages
Authorization: Bearer YOUR_API_KEY
anthropic-version: 2026-10-21
content-type: application/json
```

He replaces `YOUR_API_KEY` with his own key in the connector's header settings.